Setting `User-Agent` is what Anthropic recommends to anyone building an integration on the Usage and Cost API, the legacy reporting API for Claude Console organizations. The header helps Anthropic understand usage patterns. Here it is added to a cURL request for daily usage:

```bash
curl "https://api.anthropic.com/v1/organizations/usage_report/messages?\
starting_at=2025-01-08T00:00:00Z&\
ending_at=2025-01-15T00:00:00Z&\
bucket_width=1d" \
  -H "anthropic-version: 2026-10-21" \
  -H "x-api-key: $ANTHROPIC_ADMIN_KEY" \
  -H "User-Agent: YourApp/1.0.0 (https://yourapp.com)"
```